**Q: Confused here. I use exactly one JSON output schema with Claude Opus 5.6 on Vertex AI and I still seem to hit the schema compilation limit. "Send fewer different schemas" doesn't help when I only have one!**

A single schema doesn't rule it out on Vertex AI. For Claude Opus 5.6 and Claude Sonnet 5.6, using up your organization's share of time to compile JSON output schemas is more likely, even with one schema, in these setups:

- Amazon Bedrock
- Vertex AI
- HIPAA readiness
- a customer-managed encryption key

The remedy in all four is to send requests more slowly. Expect a 529 for this condition on Vertex AI and Amazon Bedrock. On the Claude API it is a 429 with error code `schema_compilation_rate_limit_exceeded`.